Anthropic's privacy safeguards for Claude Code include limited retention periods for sensitive information, restricted access to user session data, and user control over data training preferences. Consumer users can change their privacy settings at any time at claude.ai/settings/privacy. The Commercial Terms of Service apply to Team, Enterprise and API users, and the Consumer Terms apply to Free, Pro, Max and Ultra users.